**Incident review: listener lag in Anthropic's test selection service**

**Background.** Anthropic's test selection service has a listener, which records results from every continuous integration (CI) run, and a selector, which uses that history to choose tests for opened pull requests (PRs). Lag is how far the listener trails incoming jobs. The details come from Sachin Malhotra's September 14, 2026 article.

**Why lag matters.** Malhotra put the effect of 20 minutes of lag at tens of thousands of test updates missing from the selector. A merged bad change then fails a test for everyone and triggers needless investigations, a flaking dependency blocks merges with flaky reds, and fixed or new tests stay unrun until the listener catches up, risking a regression.

**Detection.** For months, Malhotra kept a long-running session in an internal version of Claude Tag dedicated to monitoring the service. Whenever lag exceeded 50,000 jobs, Claude pinged him and resumed the discussion of next steps. Claude often argued for an overhaul, he reported, but the team usually settled on another patch.

**Failure.** In March, the process hit its memory limit by mid-afternoon on most weekdays. Only four bugs were found, a new memory allocator changed nothing, and the team would not risk memory profiling a heavily loaded single instance. Restarting bought less than a day.

**Impact.** Daily restarts left the service gradually further behind. Several times it lagged by more than an hour, and many job results went unrecorded. Malhotra stressed that this did not mean CI skipped those PRs or that untested code reached production. The selector was deciding from stale data, which mostly meant running tests already very flaky or widely failing.